# Decision guide: who fixes a Claude Tag notice in Slack

Claude Tag is the feature that answers `@Claude` mentions in Slack. Some of its problems can't be solved by the person who sent the mention, and two different people may own the fix. The **Claude admin** manages your organization's Claude account at claude.ai. The **Slack administrator** runs Slack, and is often somebody else. If you can't name your Claude admin, ask whoever set Claude up in your workspace.

## Claude answers with a notice

Each of these notices goes to the Claude admin.

| What the notice says | What lies behind it |
|---|---|
| Begins "Claude isn't on in this channel yet" | The Claude admin hasn't finished setting up Claude Tag. |
| "Claude is disabled in this channel" | Claude Tag is off for the channel, for its workspace, or for the organization. |
| Begins "Claude is off in channels shared across your Slack workspaces" | The Claude admin has to handle it. |
| The legacy Claude in Slack bot is retired | The channel is still on the **Legacy (disabled)** version. |

## Claude answers with nothing

First check that the Claude app is installed, that Claude is in the channel, and that Claude Tag is on there. If a mention still draws no reaction and no reply after those three checks, choose the recipient by how far the silence reaches:

* **One channel is silent:** go to the Claude admin.
* **A whole workspace or a whole Enterprise Grid is silent:** go to whoever administers Slack for you, since that fix usually takes a Slack admin.